**Q: I read through SEP-2127 expecting the full Server Card schema and didn't find it. Where does the real definition live?**

It's in a separate repository. According to SEP-2127 (created 2026-01-21), the MCP Server Card extension, which defines metadata documents for discovering remote Model Context Protocol servers, is incubated in `modelcontextprotocol/experimental-ext-server-card`, described as graduating to `ext-server-card` on acceptance.

That repository holds the TypeScript schema, which is the source of truth, and the JSON Schema generated from it. It also has valid and invalid example documents that a validation script exercises. Its discovery documentation contains the full threat model and the normative CORS, caching and transport requirements. The proposal itself is Final and preserved as a historical record, so implement against the current, versioned extension specification.